The canvas-design skill in Anthropic's anthropics/skills repository gives Claude an image to guide multi-page work, which is done when additional pages are requested. Claude is to treat the first page as just a single page in a whole coffee table book waiting to be filled. The pages that follow should be unique twists on the original and memories of it, and they should almost tell a story in a very tasteful way. The skill tells Claude to exercise full creative freedom in making them.